Architects use a building-code assistant that holds a long regulation document in a cached conversation. The developer wants routine lookups to be cheap and tricky fire-egress questions to get deeper work within the same chat. His first attempt returned a 400 error.

On supported platforms, Claude Opus 5 can change its effort level, which sets how many tokens it spends, partway through a conversation. A per-message `output_config` makes the change and preserves the prompt cache. The error came from another field: his requests carried `thinking: {"type": "disabled"}`. Claude Opus 5 rejects that value with a 400 error when it is combined with a per-message effort change, and also at `xhigh` or `max` effort.

Either of two edits resolves it. He can omit the `thinking` field (`Thinking` in the C# and Go SDKs), or he can send `thinking: {"type": "adaptive"}`.